**Worked example: scopes for a Zoom outbound campaign tool**

Suppose a developer is building an app that sets up an outbound campaign in Zoom Contact Center, fills its contact list and later removes the campaign. The classic OAuth scopes reference in the Zoom plugin for Claude maps each API to a scope, the named permission the app requests. Three resources are involved: the campaign, the campaign contact list and the individual contacts inside a list.

1. **Create the contact list.** Creating, updating and removing a campaign contact list fall under `contact_center_outbound_campaign_contactlist:write:admin`.
2. **Add contacts.** Creating a contact in a list, updating it and removing it fall under `contact_center_outbound_campaign_contacts:write:admin`.
3. **Check the data.** Getting and listing contact lists uses `contact_center_outbound_campaign_contactlist:read:admin`. Getting and listing the contacts within a list uses `contact_center_outbound_campaign_contacts:read:admin`.
4. **Create the campaign.** `contact_center_outbound_campaign:write:admin` covers creating a campaign and updating its status.
5. **Edit the campaign.** The Update an outbound campaign API has its own scope, `contact_center_outbound_campaign:update:admin`.
6. **Show campaigns on screen.** Listing and getting campaigns uses `contact_center_outbound_campaign:read:admin`.
7. **Remove the campaign.** Deletion has a separate scope, `contact_center_outbound_campaign:delete:admin`.

The total is eight scopes: four for campaigns, two for contact lists and two for contacts. The grouping differs between resources. For lists and contacts, one write scope holds create, update and remove together, while campaigns spread those operations across the write, update and delete scopes. A version of the app without step 7 would have no call associated with the delete scope.